**How many browser tool use block types exist**

Thirty-one block types can represent a browser tool call in the Claude platform's beta Messages API. One of them handles navigation (`BetaBrowserNavigateToolUseBlock`). Others handle tabs through `list_tabs`, `new_tab`, `switch_tab` and `close_tab`, and others read content through `read_page`, `get_page_text` and `read_console`. All 31, including ones not named here, are gathered in a single union called `BetaBrowserToolUseBlock`.